Calling `client.beta.files.list` with a `scope_id` alone is not enough to list the files of a Claude Managed Agents (beta) session. The filter depends on a beta header that the SDK's beta files namespace leaves off unless the caller supplies it. SDK code fixes this by adding `betas: ["managed-agents-2026-04-01"]` to the list call, and a request made without an SDK carries the equivalent header:

```
anthropic-beta: managed-agents-2026-04-01
```